Podcast editors who add a transcript-cleanup service's connector in Claude currently have to leave, fill in a registration form, and come back. The service's developer would like new users to get an account in one step instead.

Sign-up from your connector fits this goal on Claude Platform. It shows a dialog box in Claude that offers **Continue with Claude** to people adding the connector, and it stays off for a listing until the developer asks Anthropic to turn it on.

Before requesting a review, the developer should look at the Claude Console organization's data settings. With a setting such as zero data retention, HIPAA readiness, or a customer-managed encryption key, connectors can't be submitted in the Console, and those three are examples rather than a full list. Such an organization contacts Anthropic support instead. Signing in with Claude is a Beta Service, so behavior can change.